Adding a service account to a workspace with the public beta Anthropic Terraform provider takes three pieces of information: which account, which workspace and which role. The account's tagged ID goes in `service_account_id`, the workspace's ID goes in `workspace_id`, and the role for that workspace goes in `workspace_role`. Each value is a String and none can be omitted. Together they are the required arguments of `anthropic_workspace_service_account`.

```terraform
  service_account_id = "svac_01SDCCSbTxrXDpWc1phhtcfK"
  workspace_id       = anthropic_workspace.example_workspace.id
  workspace_role     = "workspace_admin"
```